**I have an Admin API key already. Isn't that enough on its own to pull Anthropic's Activity Feed?**

The kind of key is only half of it. Reading the Compliance API Activity Feed (`/v1/compliance/activities`) requires the `read:compliance_activities` scope on the key that makes the request. Two kinds of key can carry it: a Compliance Access Key or an Admin API key. So your Admin API key is an acceptable type, provided that it holds that scope, and the Compliance API must also be enabled for your organization. The requirement is the same whether your integration polls time windows or reads incrementally from a cursor.